A developer testing the beta for signing in with Claude might complete a sign-in and then find that no sign-in connection exists for the test user. Anthropic creates that record, the lasting link between an app and a Claude account, only when the user approves the app keeping its access beyond the sign-in. The name of that approval is offline access, and a sign-in without it produces no connection.